Three weeks after emailing a batch of dental offices, an IT support contractor cannot remember which ones he already wrote to. Repeating himself would look careless. The outreach-composer skill in Anthropic's small-business plugin ends its workflow with a logging step for this reason, and it calls contacting someone twice with the same opener "a visible, avoidable mistake."

When HubSpot is connected, Claude is told to log every touch there, a touch being one outreach message to a contact. Each entry records what was sent, when, to whom, and where it sits in the sequence. If the owner has no CRM, the system that stores customer records, the skill has Claude keep the record in a file, so that the next run knows who has already been contacted.